A newsletter-writing service is consolidating its cloud accounts and wants Claude to use a fresh key from Google Cloud KMS in place of the old one in Azure Key Vault. The developer assumes he can just pick the new key for the existing workspace.

On Claude Platform he can't. The key is a customer-managed key (CMEK), held in the customer's key management service and used by Anthropic to encrypt data, with access through Enterprise Frontier Safeguards (beta) or Enterprise Data Controls. Attaching one to a workspace is permanent, so a different key means a new workspace.

First the new key is created and registered with Anthropic, and a new workspace is created. An Organization Admin opens the Data retention page in the Claude Console, selects that workspace, chooses the key under **Encryption key** and saves, before the workspace serves traffic. The developer then moves the service's traffic over.